**Do all writes by the EFS review role have to carry `If-None-Match`, or only some?**

Only some. The Amazon S3 Terraform setup file for a customer-held bucket with Enterprise Frontier Safeguards (EFS) on Claude Platform splits the review role's `s3:PutObject` permission into two statements.

`ReviewCreatesSummariesAndNotices` covers `review-summaries/*` and `review-notices/*` and includes this condition:

```hcl
Null = { "s3:if-none-match" = "false" }
```

The header is mandatory there, so the role can only create new objects: S3 refuses a write onto a name that is taken. `ReviewWritesCasesNamingTheKey`, which covers `review-cases/*`, has no `If-None-Match` requirement.

Both statements require SSE-KMS (`aws:kms`) with the bucket's key, and neither applies when the source identity is `anthropic-efs-review-removal`.